Someone who makes a video in Claude may want to adjust it afterwards and store the outcome. One plugin in the Claude marketplace supports both: each result it produces is an editable scene, which the user can refine and then render another time, and the user's Picsart Drive is available as a place to save results. That plugin is Picsart Media Studio.